**What schema does the `wait` tool need?**

*Every tool I've ever sent to the Claude Messages API had a description and an `input_schema`, so I assume `wait` takes an empty object schema?*

It takes neither. For async tools, the entry in `tools` has just two fields, a type and a name:

```json
{ "type": "wait_20261101", "name": "wait" }
```

The type is `wait_20261101` and the name is `wait`. Claude calls this tool when it has nothing else to do or say until a slow tool's result arrives, and your application answers that call, so the waiting happens in your code. The entry needs no beta header. It does need Claude Opus 4.8 or a newer model, because a request with the wait tool returns a 400 error on an older one.